**Q: Redacting an old memory version on Claude Platform on AWS: delete permission or update permission?**

Update. `POST /v1/memory_stores/{id}/memory_versions/{id}/redact` requires the AWS IAM action `aws-external-anthropic:UpdateMemoryStore`. In Claude Managed Agents memory stores, that action governs every write to a store's contents, so it also covers creating a memory (`POST /v1/memory_stores/{id}/memories`), updating one (`POST /v1/memory_stores/{id}/memories/{id}`) and deleting one (`DELETE` on that same path). `DeleteMemoryStore` applies to removing the store itself.

To find the version you want to redact, you also need `GetMemoryStore`. It authorizes listing and reading memories at `GET /v1/memory_stores/{id}/memories` and `/memories/{id}`, and versions at `GET /v1/memory_stores/{id}/memory_versions` and `/memory_versions/{id}`.